A paralegal researching search tools dislikes waiting on long answers but does not want a weaker model just to save a few seconds. He asks whether, between two premium options, one was faster without giving up much capability.

Anthropic's customer story about Perplexity addresses this for the two models Perplexity offered paid users of its conversational answer engine. It said Claude 3.5 Sonnet offered intelligence similar to Claude 3 Opus and was 2x faster than Claude 3 Opus. The story then tied that speed to price: the performance boost, together with Claude 3.5 Sonnet's cost-effective pricing, made it ideal for complex, context-sensitive tasks. The comparison is Anthropic's, and the baseline for the 2x figure is Claude 3 Opus.